Skill content scanning, a Claude Enterprise feature for custom Skills in claude.ai and Claude Cowork, applies to Skills that members upload or edit after the **Plugin security scanning** setting is turned on. Each scan checks for signs of malicious behavior. Those signs include hidden code execution, transfer of the organization's data to an outside service, and instructions that tamper with Claude's safeguards.